Saving chat history for a home-renovation estimator raised a question: a web search was requested in one reply and answered in the next, so should the two replies be merged into one stored message? They should stay apart.

In the first Claude API response, `stop_reason` was `tool_use`, with a call to the estimator's own materials function beside a waiting web search, a server tool that the API runs. After the follow-up request delivers the `tool_result` blocks, the API adds them to Claude's unfinished turn, runs the waiting server tool, and continues. For a server tool that Claude called directly, the next response's `content` starts with that tool's result block, here `web_search_tool_result`.

On later requests, `messages` keeps three separate entries in this order: the first response, the user message with the `tool_result` blocks, and the next response.